**We're shipping a fix so our code stops editing history. Do we reset live conversations to their original system prompt?**

Don't. On Claude models with preserved thinking, such as Claude Opus 5.6, any release that alters your system prompt or tools is a change inside conversations already running, and an append-only fix can count as one. Pin each running conversation to the `system` and `tools` of its last successful request: its newest thinking was produced after that version, and an earlier version would invalidate it. The updated values go to new conversations only.

Safety changes are the exception. When the release removes a tool or changes an instruction for safety, bring it to running conversations as well, by appending a system message that holds the instruction or a `tool_removal` block (the latter with the beta header for your case).